**Decision guide: which `client.files` call manages a stored file?**

Once files exist in the Claude Files API, the Anthropic Python SDK (0.124.0 or later, no beta header) offers a small set of management calls. A file ID is a string such as `"file_011CNha8iCJcU1wXNR6q4V8w"`. Choose by what you need.

**You want to see everything stored.** Put `client.files.list()` straight into a `for` loop. The SDK handles pagination, moving through all pages for you, and each item has `id`, `filename` and `size_bytes`.

**You want a look at the first page only.** Read `client.files.list().data`. It stops after page one, which makes it the wrong choice for a complete inventory.

**You have an ID and want to know what it is.** Call `client.files.retrieve_metadata(file_id)` and read fields such as `filename` and `mime_type`.

**You need the contents of a generated file.** When the code execution tool or a skill created the file, call `client.files.download(file_id)`; uploads from users don't qualify. Then pick a destination: `write_to_file("output.txt")` saves to disk, `read()` gives bytes in memory, and `text()` gives text in memory. Each is a method call with parentheses.

**You no longer need the file.** Pass its ID to `client.files.delete(file_id)`.

```python
import anthropic

client = anthropic.Anthropic()
file_id = "file_011CNha8iCJcU1wXNR6q4V8w"

for f in client.files.list():
    print(f.id, f.filename, f.size_bytes)

info = client.files.retrieve_metadata(file_id)
print(info.filename, info.mime_type)

file_content = client.files.download(file_id)  # tool- or skill-created file
file_content.write_to_file("output.txt")

client.files.delete(file_id)
```

Listing and deleting are free operations.